Ingrid builds a progress panel for a translation agency and wants a new row to appear the moment the main agent launches a helper. She copied her "helper finished" handler, which reads a per-helper transcript path, and plans to reuse it unchanged.

The event she needs in the Python Agent SDK (`claude-agent-sdk`) is `SubagentStart`, and its input is smaller. `SubagentStartHookInput` adds only three fields to `BaseHookInput`: `hook_event_name` (always `"SubagentStart"`), `agent_id` (the subagent's unique identifier) and `agent_type`. The inherited fields are `session_id`, `transcript_path`, `cwd` and the optional `permission_mode`, `prompt_id` and `effort`. The field `agent_transcript_path` belongs to `SubagentStopHookInput`, so she removes it from the start handler.

```python
from typing import Any
from claude_agent_sdk import ClaudeAgentOptions, HookMatcher, HookContext


async def add_row(
    input_data: dict[str, Any], tool_use_id: str | None, context: HookContext
) -> dict[str, Any]:
    print("started", input_data["agent_id"], input_data["agent_type"])
    return {}


options = ClaudeAgentOptions(
    hooks={"SubagentStart": [HookMatcher(hooks=[add_row])]}
)
```